**Questions IT teams ask about Claude in Chrome**

Claude in Chrome is a browser extension that lets Claude read, click, and navigate websites for users. Its admin controls are available on Team and Enterprise plans.

**Do we need new tooling to restrict who installs it during a pilot?**
Probably not. Chrome extension management is already in place at most Enterprise organizations, and those same controls can limit which employees are able to install the extension in a pilot phase.

**Our network is locked down. What does the extension connect to besides the chat endpoints?**
It connects to `wss://bridge.claudeusercontent.com`, the bridge endpoint that Claude Desktop also uses, and to standard telemetry services. Restrictive environments need to allow those connections.

**Does it support zero data retention?**
No. Zero data retention (ZDR) is unsupported for Claude in Chrome, and the same is true of Claude Cowork.

**Can we keep Claude Desktop from handling browser work through the extension without toggling the extension off?**
Yes. Disabling `isLocalDevMcpEnabled` in your Enterprise configuration is the alternative to switching the extension off entirely.

**What should employees read first?**
Anthropic recommends sharing three articles before people begin. For installation and core capabilities, point them to "Get started with Claude in Chrome." For risks and best practices, send "Use Claude in Chrome safely." To show them how they control what Claude can access, share the "Claude in Chrome permissions guide."